A business analyst has to split a forecast about AI in software development among three readers: a development lead, a tooling specialist and a chief operating officer. He needs to know how the forecast is organized so that each person gets the relevant part.

Anthropic's 2026 Agentic Coding Trends Report sorts its eight predicted trends into three categories. Foundation trends are those Anthropic believes will reshape how development work happens. Capability trends look to expand what coding agents can accomplish. Impact trends are those Anthropic anticipates will affect business outcomes and organizational structures.

Using these descriptions, the analyst can send the foundation trends to the development lead, the capability trends to the tooling specialist, and the impact trends to the operating officer. His cover note should say that all three categories contain Anthropic's predictions for 2026.